**Am I correct that the Lovable MCP Server handles visibility for folders as well as for individual projects?**

Yes. The Lovable MCP Server, the connector that the Claude marketplace lists under the name Lovable, provides two visibility tools. One is `set_project_visibility`, for projects, and the other is `set_folder_visibility`, for folders. Both names begin with `set_`, and they are the only two tools in the server's list that mention visibility. They sit alongside the other tools that the server offers for creating, iterating on, inspecting and deploying Lovable projects, such as `create_project` and `deploy_project`.